The salon-bookings component of Beauty Salon CRM by MakeBox handles the schedule for this Claude marketplace plugin. It shows a salon's day or week arranged by stylist and finds free times. It can also book, move or cancel a visit, and it does so after approval. It is meant for questions from a hair, nail, lash or barber salon, such as what is on today.